**Q: A teammate wants to use skills that come from an MCP server in Claude Code. I said to hold off because I thought that wasn't fully released. Am I behind?**

Yes, that changed. Claude Code 2.1.353, released on December 18, 2026, announced that skills from MCP servers were now generally available. MCP is the open standard that Claude Code uses to connect to outside servers, and the skills that such a server provides reached general availability in that release.

If you aren't sure whether your teammate's install is recent enough, have them check the installed version:

```
claude --version
```

Version 2.1.353 is the one where skills from MCP servers became generally available.